**A quarterly report as a workbook and a slide deck**

Imagine an agent on Claude Managed Agents (beta) that must deliver its results as an Excel workbook plus a PowerPoint presentation. Those formats, together with Word and PDF, count as common document tasks, and Anthropic already provides reusable expertise for them in the form of pre-built Anthropic skills. You list each one by name when creating the agent, as in this TypeScript SDK call:

```ts
const agent = await client.beta.agents.create(
  {
    name: "Financial Agent",
    model: "claude-opus-5-6",
    system: "You are a financial analysis agent.",
    skills: [
      { type: "anthropic", skill_id: "xlsx" },
      { type: "anthropic", skill_id: "pptx" },
    ],
  }
);
```